**Q: I'm fairly new to observability, and my team wants our Claude calls to show up in our traces. We use the AWS flavor of Anthropic's C# library. Do I have to wrap every call in my own timing code?**

You don't need to for the SDK's own spans. Anthropic.Aws, the AWS package of the Anthropic C# SDK, gained native support for OpenTelemetry tracing in its client with version 0.6.0, released on 2026-10-14. OpenTelemetry is an open standard for telemetry, and a span is one timed operation within a trace. "Native" means the SDK produces spans itself. Check that your project is on 0.6.0 or later, then add the `com.anthropic.sdk.csharp*` source to your tracer provider to receive them. Should you want tracing off, initialize the client with `OpenTelemetry = false` or set `ANTHROPIC_OPEN_TELEMETRY=false`.